`disableBypassPermissionsMode` is a Claude Code setting that stops anyone from entering the `bypassPermissions` permission mode. It belongs inside the `permissions` object and takes the string `"disable"`. When it is set in managed settings, which a platform team deploys through MDM or the admin console, an engineer's own settings files, project files and `--settings` values can't override it.

```json
{
  "permissions": {
    "disableBypassPermissionsMode": "disable"
  }
}
```